Buyers on a greeting-card site pick an occasion and a tone, then fill in a short "anything else we should know?" line before Claude writes the verse. The team can't agree whether that line is content or an instruction.

When it's unclear whether an offering on Claude Platform is promptable (open-ended instructions and output) or non-promptable (reliably limited in one or both), contact your Anthropic account team before going live. Describe three things: what end customers (your own customers) can enter, what they see, and how you enforce the limit. Until the team answers, treat the offering as promptable. For a card site offering Enterprise Frontier Safeguards (EFS) or, on certain models, zero data retention (ZDR), that means each end customer has to be eligible when first served with it.